# Troubleshooting: a file download from the Claude API fails

**Symptom.** A request to `GET /v1/files/{file_id}/content`, the Download File method of the Claude API's beta Files API, comes back with an error status in place of the file's content.

**Step 1: read the error code.** The HTTP status is not enough to identify the failure, because five of the method's six specific errors share status 400. Open the response body and look at `error.details.error_code`, the field that holds the code for each of those six errors.

**Step 2: match the code.**

| `error.details.error_code` | HTTP status |
|---|---|
| `file_not_downloadable` | 400 |
| `cmek_key_disabled` | 400 |
| `cmek_key_network_blocked` | 400 |
| `claude_code_key_creator_not_member` | 400 |
| `organization_on_hold` | 400 |
| `file_expired` | 404 |

**If the status is 404.** Check for `file_expired`. Among the codes specific to Download File, it alone uses 404.

**If the status is 400.** Any of the other five codes is possible. The two codes that begin with `file_` do not share a status: `file_not_downloadable` arrives as a 400, unlike `file_expired`. Both `cmek_key_` codes are 400s, and so are `claude_code_key_creator_not_member` and `organization_on_hold`.

**If nothing in the table matches.** Download File, like every Claude API method, can also return the general HTTP errors. The six codes above are additions to those errors, so a failed download does not always correspond to a row in the table.